**`UserProfileId` has a default in the EFS template, so it's optional and I can skip it, right? We offer Claude to our own customers and this bucket is for one of them.**

In your case it is required. When an Enterprise Frontier Safeguards (EFS) bucket is for one customer of a company that offers Claude to its own customers, don't deploy the CloudFormation template without that customer's user profile ID. The format is "uprof_" followed by 1 to 58 letters, digits and "_".

The parameter sets the scope of the roles. Given a value, they accept only the calls Anthropic makes for that customer. Left empty, which is the default, they accept calls made for the whole organization that `OrganizationId` names, and that can include your other customers. Empty suits every other kind of bucket.